The router inside a podcast-editing service splits Claude traffic into two lanes: studios that use Enterprise Frontier Safeguards (EFS), which keeps retained prompts and responses in customer-controlled storage, and independent hosts who don't. The design borrowed the idea of "a workspace without EFS" for the second lane, and the engineer porting it to Amazon Bedrock can't tell what to create.

The second lane needs no project. A workspace without EFS is a Claude Platform concept; its Bedrock equivalent is sending requests without a project. The router passes only the host's `user_profile_id`, which identifies the end customer to Anthropic, and omits the project ID, such as the `X-Amzn-Bedrock-ProjectIdentifier` header on `InvokeModel`. Amazon stores and reviews those requests if they are retained.

Routing mistakes can go unnoticed: a studio's request that names no project can be served without EFS and with no error.